A developer who has drafted only a couple of examples for a prompt can ask Claude to write more, using the first set as a basis. Someone unsure about quality can have Claude assess whether the examples are relevant and diverse. The number to aim for is three to five, which gives the best results with current Claude models, Claude Haiku 4.5 and Claude 4.6 and later models included. That range is the recommended example count for few-shot prompting, also known as multishot prompting.